Identifying one certificate on an MCP tunnel through the Claude Admin API requires saying which tunnel it is registered on and which certificate is wanted. Those two values travel as strings in the URL path: the tunnel's ID goes in `tunnel_id`, and the certificate's ID goes in `certificate_id`. They are the path parameters of Get Tunnel Certificate, a deprecated endpoint due for removal after a migration window in favor of `/v1/tunnels` on the Claude API.